**Where did "List Tools" go in the MCP Inspector?**

I've tested Python MCP servers before, and my habit is to connect, open Tools and hit "List Tools". Now I can't find that button anywhere. How do I get my tools to display?

**Answer:** That step no longer exists in version 2 of the MCP Inspector, which is the version that `mcp dev` in the Python MCP SDK now starts. Turn on the switch on your server's card, open the Tools tab, and your server's tools are listed there without any "List Tools" button. The habit you describe comes from version 1, where you had to click "List Tools" to see the available tools. From the list, select a tool to open its testing interface.